The model × effort walk is the part of a Claude cost-reduction search that compares combinations of model tier and effort setting. Its position depends on whether an eval is available to measure quality. With one, the walk comes early, since the eval can reveal that a stronger model run at lower effort is the cheaper configuration. Without one, swapping models carries the most risk of any change and is left until last.